Checking HIPAA eligibility one sub-feature at a time gives an identical answer across Anthropic's beta agent product: none is eligible. That includes the live response previews known as event deltas, even though their `event_start` and `event_delta` events are never persisted. The status applies to `/v1/agents`, `/v1/sessions`, and `/v1/environments`, the endpoints of Claude Managed Agents.